An MCP client is a component defined by the Model Context Protocol (MCP) with two jobs. It maintains a connection to an MCP server, the program that provides context, and it obtains context from that server for the MCP host to use. The host is the AI application, such as Claude Code or Claude Desktop, that creates and manages the client.